**Q: I wrote a Claude Code skill that sets its own `model`. Does invoking it mess with my session's caching?**

It can. If the `model` value of a skill or command applies and names something other than the model your session is currently on, Claude Code treats that turn as a model switch. Prompt caches are kept per model, so the request reads your full conversation history with no cache hits. The change is temporary: your next prompt goes back to the session model.

The exception is a skill or command that uses `context: fork`. In that case the `model` value is handed to a subagent, which has its own cache, instead of switching the model for that turn of your main conversation.